**Putting an argument's value into MCP prompt text**

A prompt that works on a particular document needs that document's ID inside its wording. In a Python Model Context Protocol (MCP) server, the prompt function can do this with an f-string: the argument appears as a placeholder such as `{doc_id}` and is filled in when the function runs. The finished text then goes back as one user message through `base.UserMessage`.

```python
    prompt = f"""
The id of the document you need to reformat is:

{doc_id}
"""

    return [base.UserMessage(prompt)]
```